`teammateDefaultModel` is a Claude Code global config key that was removed in v2.1.234, along with its `/config` row, **Default teammate model**. Setting it on current versions has no effect. Through v2.1.233 it chose the model for agent team teammates when your prompt named none for them. It accepted a model alias such as `"sonnet"`, a full model ID, or `null` to follow the lead's model, and it was unset by default.